# Design note: model roles and request volume in a LlamaIndex sub-question pipeline

**Context.** This note describes the Python design in the Claude Cookbook recipe "SubQuestionQueryEngine" (published March 1, 2024). The pipeline uses LlamaIndex's `SubQuestionQueryEngine`, which splits a multi-document question into smaller ones.

**Two models with separate jobs.** The LLM is Claude Opus 5.5, reached through LlamaIndex's `Anthropic` class under the ID `claude-opus-5-5`. The embedding model is not Claude. It is the Hugging Face model `BAAI/bge-base-en-v1.5`, loaded with `HuggingFaceEmbedding`.

```python
from llama_index.core import Settings
from llama_index.embeddings.huggingface import HuggingFaceEmbedding
from llama_index.llms.anthropic import Anthropic

llm = Anthropic(model="claude-opus-5-5")
embed_model = HuggingFaceEmbedding(model_name="BAAI/bge-base-en-v1.5")

Settings.llm = llm
Settings.embed_model = embed_model
Settings.chunk_size = 512
```

**One place for configuration.** Both models and a chunk size of 512 are assigned on the `Settings` object from `llama_index.core`. The calls that follow, such as `VectorStoreIndex.from_documents(...)`, `as_query_engine(...)` and `SubQuestionQueryEngine.from_defaults(...)`, receive neither an LLM nor an embedding model as an argument.

**Claude API traffic per question.** One user question does not equal one API call. When the recipe compared Uber's and Lyft's revenue growth from 2020 to 2021, the engine generated 4 sub-questions, and the log recorded six POST requests to `https://api.anthropic.com/v1/messages`. The first came before the sub-questions were printed. Four more accompanied the sub-answers, one each. The sixth appeared after the last sub-answer.